**Three gates a thinking-off request must pass on Claude Platform**

Turning off thinking has Claude reply without reasoning first. Whether a given Messages API request can do so comes down to three checks, taken in order.

**Gate one is the platform.** This gate is wide. The feature has stable availability on the Claude API, on Amazon Bedrock and Amazon Bedrock (bedrock-runtime), on Claude Platform on AWS, on both variants of Claude Models on Google Cloud (Anthropic managed and Google managed), and on Microsoft Foundry. Zero data retention (ZDR) eligibility extends to it, although Covered Models are subject to restrictions.

**Gate two is the model.** Ten model IDs support the option: `claude-haiku-4-5-20251001`, `claude-haiku-5-5`, `claude-sonnet-4-6`, `claude-sonnet-5`, `claude-sonnet-5-5`, `claude-opus-4-5-20251101`, `claude-opus-4-6`, `claude-opus-4-7`, `claude-opus-4-8` and `claude-opus-5`.

**Gate three is the value and the effort level.** The request field is `thinking.type`, and its off values are `"disabled"` and `"between_tools"`. A model takes one of the pair or neither of them, so a value cannot be assumed to carry across models. Claude Sonnet 5.5 takes `between_tools`. Claude Haiku 5.5 and Claude Opus 5 take `disabled`. All three of these models add a ceiling on effort, the setting lowered for faster or cheaper responses: it must be `high` or lower for thinking to be off. These pairings and the ceiling are the same on every platform named in gate one.

As an example, `claude-opus-5` on Microsoft Foundry clears the first two gates, and it clears the third with `thinking={"type": "disabled"}` at `high` effort.